**Q: To save money I turned effort down on a Claude Sonnet 5 file-management agent. It now skips its intro sentence, bundles steps together and ends with little more than "done." Did I break something?**

Nothing is broken. In the Claude Messages API, `output_config.effort` sets how many tokens the model spends on its whole response. With tools, it shapes both the calls and the text written around them.

On Claude Sonnet 5 and the other models that support effort, a lower level tends to bring four changes. The model makes fewer tool calls, merges several operations into a single call, starts acting with no preamble, and confirms completion with a terse message. These are tendencies, so individual responses can vary. If you want the explanations back, move up a level; `high` is Claude Sonnet 5's default on the Claude API.